**How to set up a Video On-Demand channel with the Zoom Events API**

This guide follows the Zoom Events API inventory in the Zoom plugin, a partner-built Claude plugin in Anthropic's knowledge-work-plugins repository. Video On-Demand (VOD) channels sit under a hub, not under an event, so the starting point is a hub ID. Prefix each path with `https://api.zoom.us/v2`.

1. Check which channels the hub already has with `getVODChannels`, then create a new one with `createVodChannel`.

```
GET  /zoom_events/hubs/{hubId}/vod_channels
POST /zoom_events/hubs/{hubId}/vod_channels
```

2. Put videos in the channel with `AddVODChannelVideos`, and confirm the contents with `ListVODChannelVideos`. To take out one video, call `DeleteVODChannelVideo`, which adds the video ID to the path.

```
POST   /zoom_events/hubs/{hubId}/vod_channels/{channelId}/videos
GET    /zoom_events/hubs/{hubId}/vod_channels/{channelId}/videos
DELETE /zoom_events/hubs/{hubId}/vod_channels/{channelId}/videos/{videoId}
```

3. Read the channel's registration questions with `getRegistrationQuestionsForVODChannel`, and change them with `updateRegistrationQuestionsForVODchannel`. This update uses PUT.

```
GET /zoom_events/hubs/{hubId}/vod_channels/{channelId}/registration_questions
PUT /zoom_events/hubs/{hubId}/vod_channels/{channelId}/registration_questions
```

4. When a VOD channel action is needed, send a POST request to the channel's `actions` path. The operation ID is `vodChannelActions`.

```
POST /zoom_events/hubs/{hubId}/vod_channels/{channelId}/actions
```

The plugin's inventory is meant for endpoint discovery. It notes that scope names are defined per operation and frequently use granular names, and it advises checking the Zoom API Hub operation page for the exact scopes before implementation.